**Frequently asked questions from product managers about sign-up from a Claude connector**

*What is the feature?* When someone adds your connector in Claude, a dialog box can offer **Continue with Claude**. This is sign-up from your connector, part of Signing in with Claude. It is a Beta Service, meaning prerelease software whose endpoints, parameters, and behavior can change during the beta, and it might not be suitable for production use.

*Will our users see it as soon as engineering ships?* No. The dialog box is off for your listing until you ask Anthropic to turn it on, and Anthropic reviews the connector first.

*Can we release it to a small group?* After Anthropic turns it on, you can't limit the dialog box to testers. Try it beforehand on the connector's test page on claude.ai, which displays the dialog box each time you click **Connect** or **Test again**. Using that page doesn't start a review.

*How do we learn the result of a review?* No email arrives. Open the OAuth app's **Settings** tab in the Claude Console and read the **Sign-up with Claude** column in the connector's row. It shows **Test link only**, **In review**, **Live**, or **Not approved**. An approved connector keeps reading **Test link only** until Anthropic turns on the dialog box, so ask Anthropic support about approval instead of submitting again.

*Is a rejection final?* A connector marked **Not approved** can go through review again. Anthropic support can tell you why it wasn't approved.

*How quickly does it reach people, and can we undo it?* Once the status reads **Live**, users get the dialog box within about 2 hours, and you should test from your listing as soon as it appears. Only Anthropic support can turn it off, which also takes about 2 hours.